Ten flows, split evenly by role, make up the set of capabilities that the anthropics/commerce-agents reference can add to an existing agent. A merchant agent can take on `performance-insights`, `catalog-listings`, `inventory-operations`, `pricing-promotions` or `marketing-campaigns`. A shopping agent can take on `search-discovery`, `planning-goals`, `purchase-research`, `memory-personalization` or `customer-care`. A user who names none of these gets the full list and a question about which one is wanted, because that is how the commerce-builder plugin's `/add-commerce-flow` command instructs Claude to respond.